A verified organization that builds on Claude Platform on AWS should not assume the newest Mythos is there, since the docs don't list it for that platform. Stated availability covers the Claude API and Claude Models on Google Cloud (Anthropic managed), and anything else needs confirming on its docs page. Upgrading from Claude Mythos 5.1 or Claude Mythos 5 keeps traffic under the same combined rate limit, which those two share with Claude Mythos 5.2 (`claude-mythos-5-2`).